Anthropic's knowledge-work engineering plugin groups its MCP integrations, the connections to outside tools, into six categories, each with example products. Source control includes GitHub and GitLab. Project tracker includes Linear, Jira and Asana. Monitoring includes Datadog and New Relic. Incident management includes PagerDuty and Opsgenie. Chat includes Slack and Teams. Knowledge base includes Notion and Confluence. The complete list of supported integrations is in the plugin's CONNECTORS.md file.